**Background sessions under `permissions.blockWritesOutsideWorkingDirectories`**

`permissions.blockWritesOutsideWorkingDirectories`, when on, leaves a Claude Code background session without `EnterWorktree`, the tool for entering a git worktree. Claude Code refuses a background session's edits in the main checkout until the session calls that tool. Any one of three options lets the session edit. Start it in a worktree:

```bash
claude --bg --worktree
```

Alternatively, set `worktree.bgIsolation` to `"none"`, or have Claude edit in a worktree made with `git worktree add` under the directory the session started in.